**Who to ask about domains, and who to ask about roles**

Deciding which synced group receives which role in a Claude child organization, and which identity provider that mapping uses, is work for that child organization's admins, who can also see the identity provider behind every synced group. Managing the identity providers themselves, the SSO applications connected to Claude, falls to the parent organization's owners and admins, as does managing domains. That is the split of responsibility in the multiple identity providers beta of centralized management, available to enrolled parent organizations on Enterprise plans and Claude Platform.